Anthropic can turn off the integration that installs an EDR (endpoint detection and response) sensor in Claude's virtual machine, except in a fully third-party deployment, where that switch doesn't exist. Claude Desktop reports the case as a failed install of kind `switched_off`. Usually `edr_vendor_id` is the signer reported by the VM, but for this kind with reason `vendor_blocked` it is the vendor configured in `workspaceVmEdrVendorId` (`coworkEDRIntegrationVendor` on versions before 19.28495.0).